**Use versus full delegation in AI-assisted software development**

How often developers use AI and how much they can hand over to it entirely are two different measurements. Anthropic's 2026 Agentic Coding Trends Report puts them side by side, citing research from Anthropic's Societal Impacts team. Developers used AI in roughly 60% of their work, the research found, yet they reported being able to "fully delegate" only 0-20% of tasks.

The low delegation figure sits beside a broad account of capability. The same report says that engineering teams discovered in 2025 that AI could handle entire implementation workflows, from writing tests and debugging failures to generating documentation and navigating increasingly complex codebases. Anthropic calls the delegation finding a "critical nuance" that emerged from studying how developers actually work with AI.

From this the report argues that the transformation of software development is fundamentally collaborative. AI serves as a constant collaborator, in Anthropic's description, but effective use depends on human contributions: thoughtful set-up and prompting, active supervision, validation, and human judgment. The report says these requirements apply especially to high-stakes work.

The report's foreword, "From assistance to collaboration," closes its argument with a division of labor. The patterns emerging in 2026 suggest, according to Anthropic, that software development is evolving toward a model with two roles. Human expertise focuses on defining the problems worth solving, and AI handles the tactical work of implementation. Anthropic presents this model as a direction that the patterns suggest.